**Automated safety monitoring**

Automated safety monitoring is Anthropic's second defensive layer, working beyond the classifiers that screen individual requests to Claude in real time. It looks for patterns of misuse across many requests. Through Enterprise Frontier Safeguards (EFS), announced in public beta on November 23, 2026, Anthropic can provide this monitoring without storing any customer data, since the system analyzes data stored entirely on infrastructure that the customer controls.